**Code review: a route table for a Skills API cleanup tool (Python)**

A teammate submitted this table of methods and paths for a tool that calls the Claude Platform Skills API, which manages skills and skill versions:

```python
ROUTES = {
    "list_skills":    ("GET",    "/v1/skills"),
    "list_versions":  ("GET",    "/v1/skills/{id}"),
    "delete_version": ("DELETE", "/v1/skills/{id}"),
}
```

**`list_skills` is correct.** A `GET` on `/v1/skills` lists skills.

**`list_versions` points at the wrong endpoint.** The path as written is the Get Skill operation, which retrieves one skill. Listing a skill's versions is done with `GET /v1/skills/{id}/versions`.

**`delete_version` is the serious error.** `DELETE /v1/skills/{id}` is the Delete Skill operation, so this entry asks the API to delete the skill itself. Removing one version is a separate operation whose path names both the skill and the version: `DELETE /v1/skills/{id}/versions/{version}`.

The corrected table gives each deletion its own entry:

```python
ROUTES = {
    "list_skills":    ("GET",    "/v1/skills"),
    "list_versions":  ("GET",    "/v1/skills/{id}/versions"),
    "delete_version": ("DELETE", "/v1/skills/{id}/versions/{version}"),
    "delete_skill":   ("DELETE", "/v1/skills/{id}"),
}
```

If the tool grows, the table tops out at eight rows. The API offers create, list, get and delete for skills and the same four operations for versions, with every path beginning `/v1/skills`.